**"Not allowed in your current organization." in Claude Desktop**

This message, shown with **Disabled** on an extension listed on the **Extensions** page, means that Claude Desktop turned the desktop extension off. A desktop extension is a local MCP server packaged with MCPB (MCP Bundles), and Team and Enterprise organizations can limit which ones members install. The fix comes from an Owner, whom the member asks to allow the extension. If the member installed it from an `.mcpb` file, the request is for the Owner to upload it and add it to the allowlist, so that the member can install it from the directory.